**Was AI Fluency for educators written purely by a tech company, or were actual professors involved? My department will ask.**

Professors were closely involved. The Claude Academy course "AI Fluency for educators" came out of a long partnership between Anthropic and two professors: Rick Dakan of Ringling College of Art and Design and Joseph Feller of University College Cork. It is based on The AI Fluency Framework by Dakan and Feller, and it builds on their experience training fellow educators and teaching the framework to their students. The work was supported in part by Ireland's Higher Education Authority through the National Forum for the Enhancement of Teaching and Learning.